The first characters of a secret tell you what kind of key you hold before you call the Claude Compliance API with it:

```
sk-ant-admin01-...   Console Admin API key
sk-ant-api01-...     Enterprise Admin API key
```

For the first, creation time decides which Compliance API scopes are attached. For the second, the scopes are whichever ones its creator picked. The prefix shows the type and not the scope list. An `sk-ant-api01-` key limited to Compliance API scopes is what the platform also calls a Compliance Access Key.